**Two comment refusal messages compared**

The comment refusal messages on claude.ai's Security posture page come as a pair that is easy to confuse. One reads "This control's attestation has a comment that this page no longer shows for your organization." The other reads "This attestation may have a comment that couldn't be loaded." The text on screen can differ from these quotations in wording or in language. Other refusals also exist on the page, with causes and messages of their own.